**Q: I've run scheduled automations before, and two things always bite me: failures I can't trace and edits going live too early. How does Claude Managed Agents handle those?**

A: Shahboz Ibragimov of Anthropic's Japan team addressed both in his October 2026 account of running sales agents on Claude Managed Agents. For tracing, he wrote that when a run goes wrong he can open it in the Console and see each step the agent took. For edits, scheduled runs keep using the deployed version of an agent while he is trying out a change to it. A half-finished edit therefore doesn't end up in the next day's run.